A backend developer at a small logistics company uses an AI coding tool to draft database code. The queries it writes for her PostgreSQL database run, but she often rewrites them, and she wishes the agent had better knowledge of that database to draw on.

One option aimed at this problem is pg-aiguide, a plugin listed in the Claude marketplace at claude.com/marketplace/plugins/pg-aiguide. The listing describes its purpose in two sentences: "Give your agent Postgres skills and documentation. Helps AI coding tools generate better PostgreSQL code." Postgres is the short name for PostgreSQL. The improvement in generated code is the listing's own claim about the plugin.

To try pg-aiguide, she opens that marketplace page and uses its "Add to Claude" link, which opens in a new tab.